Product teams bring new project ideas to a privacy counsel faster than he can read them. His first question is always the same: does this one need a formal assessment, and if so which kind, or can the team simply go ahead?

The privacy-legal plugin in Anthropic's Claude for Legal repository answers that sorting question with `/privacy-legal:use-case-triage`. It determines which of three outcomes applies to a use case: a Privacy Impact Assessment (PIA), a GDPR DPIA (data protection impact assessment), or proceed. When the result points to a PIA, he can run `/privacy-legal:pia-generation`, which generates a Privacy Impact Assessment in house format.

The triage result is an aid to his own analysis and does not represent Anthropic's legal position. Both it and the generated PIA are drafts for attorney review, and he is responsible for the positions taken.